**Open source terms in the April 15, 2024 revision**

"Open Source" was one of the key changes in Anthropic's Consumer Terms of Service update effective April 15, 2024. It had two parts. First, Anthropic clarified that its software may include open source software. Second, the updated terms described how open source license terms interact with the Consumer Terms of Service. Anthropic's summary noted that this description existed, and it encouraged users to read the full terms.